Working in a Claude Console workspace set up for her own team, an engineer at a freight-tracking company tries to ask Anthropic to enable in-Claude registration for the company's connectors. The request fails.

The workspace is the likely cause. A review request for sign-up from your connector, part of the Signing in with Claude beta, must come from the organization's default workspace, and a request from another workspace fails. She switches to the default workspace, opens the **Settings** tab of the OAuth app that the live server uses, and clicks **Submit for review** under **Connectors**. The **Submit connectors for review** dialog box opens. There she selects up to 10 connectors whose servers use this app's client ID, and then clicks **Submit for review** to send the request.